An agent that should work in a particular repository, stop after a limited number of turns and run on a chosen model needs three fields in its Claude Agent SDK options. The working directory is set through `cwd` and the model through `model`, names that TypeScript and Python share. The turn cap differs by language: Python uses `max_turns` and TypeScript uses `maxTurns`. In Python they look like this:

```python
options = ClaudeAgentOptions(
    cwd="/path/to/repo",
    max_turns=8,
    model="claude-sonnet-5",
)
```